**We're on a paid usage contract for the Claude API. When does the invoice come, and is playground usage billed separately?**

Expect one usage invoice at the end of every calendar month, sent from Stripe. Playground usage isn't split out into its own invoice. For an organization on a paid usage contract, Anthropic aggregates usage across API calls, playground chats, and other services on the account, and the monthly invoice covers that combined total. This schedule applies to paid usage contracts. An organization that uses prepaid billing gets a different document, a receipt for each usage credit purchase.